# Receiving Events and Calling APIs in the Zoom Plugin's Rivet Pattern: A Comparison

One client object handles two kinds of work in the Rivet getting-started pattern that ships with the Zoom plugin in Anthropic's knowledge-work-plugins repository. The client class is brought in by a single JavaScript import, and the instance is created with `new TeamChatClient({...})` within an async immediately invoked function.

```javascript
import { TeamChatClient } from "@zoom/rivet/teamchat";
```

The instance, named `teamchatClient`, exposes `webEventConsumer` for webhook events and `endpoints` for Zoom API calls.

| | Webhook events | API calls |
|---|---|---|
| Property on the client | `webEventConsumer` | `endpoints` |
| Place in the pattern | Part of the minimal bootstrap | A common extension |
| Example shown | `"chat_message.sent"` | `chatChannels.listUsersChannels` |
| What the example does | Logs the payload | Lists the user's channels |

On the event side, the developer supplies an event name and a handler to `webEventConsumer.event`:

```javascript
teamchatClient.webEventConsumer.event("chat_message.sent", ({ payload }) => {
  console.log("event", payload);
});
```

On the API side, the developer awaits one of Rivet's typed wrappers. The call below passes a `path` object whose `userId` is `"me"`:

```javascript
const channels = await teamchatClient.endpoints.chatChannels.listUsersChannels({
  path: { userId: "me" },
});
```

Adding a wrapper call brings a Marketplace requirement with it. The pattern's required wiring says to include all scopes that the `endpoints.*` calls need. It also requires the OAuth redirect URI to match exactly `installerOptions.redirectUri`, the redirect setting given to the client constructor, plus the callback path behavior.